Mariam administers Claude Desktop 3P for a logistics company. One of her dispatch leads belongs to both the dispatch group and the supervisors group, and the two groups have different settings. She wants to predict which values he will end up with.

The Enterprise Admin Console settles this through the ranking of per-group permission policies, which are sets of settings that differ for one group. For most settings, the user gets the value from the highest-ranked policy that sets it. If none of his policies sets it, the organization-wide value applies. The ranking is the order shown at **Organization settings > People > Permission policies**, and Mariam drags policies to change it.

Some settings have their own rules: the connection, model settings, managed MCP servers, plugin marketplaces, organization plugin settings, OpenTelemetry settings, the token limit, the banner, Auto mode rules, and Claude.ai data import settings.